The team behind a warehouse scheduling tool is drawing up next year's roadmap. Their shift-summary feature calls Claude Opus 5 (`claude-opus-5` on the Claude API), and the engineering manager needs to know how long he can count on that model before someone has to swap it out.

Anthropic publishes a retirement commitment for the model: Claude Opus 5 will be retired no sooner than July 24, 2027. That is one year after its release on July 24, 2026. The date is an earliest possible retirement, so it marks the end of the guaranteed period rather than a scheduled shutdown day.

For the roadmap, the manager can treat Claude Opus 5 as available until at least July 24, 2027. Because the model already has the status Active (legacy), he should consider migrating to Claude Opus 5.6, the current Opus model.